A hotel group's pricing agent runs a script that uses a Claude API key owned by a partner analytics firm. The developer couldn't relocate that call in time, so an admin put the partner's organization ID on an allow list, and new sessions worked. Is the setup now finished?

That list is **Trusted organizations for sandboxes**, on the Claude Console's Security page, used with `limited` cloud sandboxes in Claude Managed Agents (beta). The main migration of Claude API calls leaves a trusted organization's keys where they are. They should still come out in a separate cleanup afterward: move the partner key's remaining calls out of the sandbox, then remove the key.

While the arrangement lasts, malicious sandbox code can send data to the trusted organization, and the agent's tool settings, approvals, and budget don't cover those calls. A call whose result the agent doesn't need during the session can run from the hotel group's servers or CI.